**A problem that surfaces at call time, not at update time**

Missing data retention can stay hidden while you edit an agent. Pointing a Claude Managed Agents (beta) agent at a model that has a retention requirement can go through even when the workspace falls short of it. The failure comes later, at the moment a session calls that model, and it arrives as a `session.error` event. Confirming the workspace meets the requirement before updating `model` avoids this sequence.